**Q: Test score is up a hair after my `/claude-api hillclimb` loop. Any gain beats no gain, so merge?**

Check it against noise first. Compare the baseline's confidence interval on the held-out test cases with the winning round's interval. If the intervals overlap, or a paired test over the cases isn't significant, the delta is within noise of zero and the recommendation is not to merge. A small positive number in that situation doesn't show that your Claude app improved. Write the outcome plainly in the final report, along the lines of "this didn't move the needle, here's what I'd try with more budget." That statement and a list of next ideas give the reader more to work with than a marginal gain presented as a success.